A QA lead wants thorough checking before a live release and something lighter for everyday work, without maintaining two separate slash commands in her team's Claude Code plugin.

The "Environment-Aware Command" example, `commands/run-checks.md`, in the command-development skill of the plugin-dev plugin (anthropics/claude-plugins-official) adapts its behavior to an environment argument:

```markdown
---
description: Run environment-appropriate checks
argument-hint: [environment]
allowed-tools: Bash(*), Read
---

Environment: $1

Load environment configuration: @${CLAUDE_PLUGIN_ROOT}/config/$1-checks.json

Determine check level: !`echo "$1" | grep -E "^prod$" && echo "FULL" || echo "BASIC"`
```

The argument `$1` is used in two ways. It fills in the name of the configuration file, so `staging` loads `staging-checks.json` from the plugin's `config` folder. It also sets the check level through inline bash: exactly `prod` yields `FULL`, and any other value yields `BASIC`.